**When blocking the metadata endpoint removes model credentials**

Denying sessions the cloud metadata endpoint outright has a side effect in a Claude Code self-hosted environment (public beta for Team and Enterprise plans) that calls Amazon Bedrock or Google Cloud's Agent Platform. An instance profile, or any other credential delivered through that endpoint, is cut off from Claude Code as well. To keep the block in place, choose a method that works independently of the endpoint. A Workload Identity Federation credential file does, and so does IAM Roles for Service Accounts (IRSA) on Amazon EKS; both are file-based web identities.